`anthropic-efs-` at the start of an IAM role's name gets the role refused by an Enterprise Frontier Safeguards (EFS) bucket policy unless three conditions all hold. The role is in the same AWS account as the bucket, it has no path, and its name starts with `anthropic-efs-<RoleDigest value>-`, where `RoleDigest` is the stack's 20-character parameter. For a customer's own role that needs the bucket, such as the one that deploys the CloudFormation template, keep `anthropic-efs-` out of both name and path.